Google Cloud's "Preview" label and Anthropic's "beta" label describe the same release stage for one feature on Claude models on Google Cloud (Google managed). The feature is offered by platforms, meaning companies whose own end customers reach Claude through the company's Google Cloud project. Once it is set up, the prompts and responses that get retained go to a Cloud Storage bucket in a project belonging to that company. Its name is Enterprise Frontier Safeguards, abbreviated EFS.